**Q: I'm going through the IHME GBD connector's tool list. Apart from the ones starting with "get", what is there?**

The Claude marketplace page for IHME GBD, the connector for the Institute for Health Metrics and Evaluation's Global Burden of Disease (GBD) data, shows eight tools whose names do not begin with `get`. Six of them begin with `build`:

- `build_choropleth_map`
- `build_disease_profile`
- `build_disease_children_profile`
- `build_location_profile`
- `build_location_children_profile`
- `build_risk_outcome_profile`

Five of those six names end in `profile`, and the exception is `build_choropleth_map`. The remaining two tools outside the `get` group are `check_profile_cache` and `define_term`.